**Planning question: our team lead wants retirement dates for the Claude models we run on Claude Models on Google Cloud (Google managed), and we may add a second region. Is that listed somewhere?**

Yes, and one page answers both parts. Google Cloud publishes it under the title "Anthropic Claude models on Agent Platform":

https://docs.cloud.google.com/gemini-enterprise-agent-platform/models/partner-models/claude

It shows the Claude models offered in each region, along with the dates on which they retire. Agent Platform is the Google Cloud platform through which Google operates Claude Models on Google Cloud (Google managed). Before you commit to the second region, open that page and confirm that the region carries the models you depend on. Then note each model's retirement date for your team lead.